To give a scoped Atlassian API token a place in Claude Tag, an admin first makes a bundle to hold its connector. In **Organization settings > Claude Tag > Bundles**, the sequence is **Add**, a name (`Atlassian gateway` is one example), and **Create**. On the page that opens, the **What's in it** area has its own **Add** button. After choosing **Connector** there, the option to pick for the `api.atlassian.com` gateway is **Custom connector**.